**Helping Claude Code find definitions without reading many files**

Tracking down where something is defined can mean that Claude opens and reads one file after another until it finds the right place. If your project is written in a typed language, Claude Code has a shorter route that takes Claude directly to the definition. The feature that provides it is a code intelligence plugin.